A graduate student in urban planning is beginning a literature review on street trees and summer heat. He has no reading list yet, expects to draw on dozens of articles and needs extensive citations. Since the articles are online, he wonders whether a browser-based assistant should do it.

The Claude apps are the better choice here than Claude in Chrome, the extension that acts on websites from inside the Chrome browser. The Claude apps are ideal for exploratory research, when a person does not know exactly where to look and needs Claude to discover relevant sources. They are also ideal for complex synthesis across many sources, such as reports that pull from dozens of articles or heavily cited academic research.

Claude in Chrome, available to paid plan users, would suit a narrower job, such as gathering specific information from a site behind his login.